**`{"hosts": [...]}` alone in a Claude Tag allow entry**

`hosts` is the one required field in the `match` object of a Claude Tag domain entry. An allow entry added with nothing else gets port `443`, the methods `GET`, `HEAD` and `OPTIONS`, and every path:

```json
{"match": {"hosts": ["docs.example.com"]}, "action": {"type": "allow"}}
```

This entry doesn't match `POST`, `PUT`, `PATCH` or `DELETE`. To include them, list them in `methods` or send `methods` as `null`. These defaults belong to the beta Claude Tag API, which only Claude Enterprise organizations can use.